After a cleanup week, Oyelaran deleted an old self-hosted setup that her data team had stopped using. Now Claude won't begin new work in several Slack channels, even though a name-pattern setting points those channels at a working setup.

The cause is how Claude Tag treats channel rules, which choose an environment for channels whose names match a pattern. A rule doesn't replace a workspace or **Slack** page setting whose self-hosted environment has been deleted. The rule step is skipped, so new sessions in matching channels can't start until that setting is changed.

To fix it, an Owner goes to **Claude's access > Channels**, opens the workspace's page (or **Slack** for the whole organization), and picks a different environment in **Environment** under **Sessions** on the **Advanced** tab. A fresh thread in an affected channel confirms the result.